**Which errors does the Claude SDK thread helper pass up to me, and can it just fall back when the API refuses threads?**

By default, two errors from message threads (beta, Messages API, short-lived server-side conversation storage) reach your code: `thread_fingerprint_mismatch`, a 400 for changing a fixed field such as `model`, and `thread_unsupported_request`, returned when the API refuses to use a thread.

The second has a fallback. A helper created with `continue_unthreaded` answers `thread_unsupported_request` by sending that turn and all later turns without `thread`. In Python (`anthropic` 2.2.0 or later):

```python
thread = client.beta.messages.thread(
    model="claude-opus-5-6",
    max_tokens=16000,
    unsupported_request_behavior="continue_unthreaded",
)
```

TypeScript (`@anthropic-ai/sdk` 1.2.0 or later) spells it `unsupportedRequestBehavior: "continue_unthreaded"`.